A publishing house has acquired a small imprint whose editors use a different email domain. The Claude admin wants those editors, plus two freelancers on Gmail and a consultant with a university address, to find the company's organization at sign-up.

Organization discovery on Claude Team and Enterprise plans works from a list of allowed email domains. The organization owner's domain is on the Domains list automatically. For the imprint, the admin goes to the Organization and access page in Organization settings, clicks "+ Add domain" under Domains, verifies the new domain, and toggles Discoverable on.

The freelancers and the consultant can't be covered this way, because personal email domains such as Gmail and .edu domains can't be added to the allowed list. Discovery is also unavailable if the organization has single sign-on (SSO) enabled.